**`allowed_domains` and `blocked_domains` on `web_search_20250305`**

`allowed_domains` and `blocked_domains` are optional arrays of strings on the web search tool `web_search_20250305` in the Claude API beta Messages endpoint. With `allowed_domains`, only the listed domains are included in results. With `blocked_domains`, the listed domains never appear in results. A tool definition can use one of the two parameters, but they cannot be used together.

```json
{
  "type": "web_search_20250305",
  "name": "web_search",
  "allowed_domains": ["example.com"]
}
```